DIR/result-so-far.md is a file that `/math-proof:siege`, in the math-proof plugin for Claude Code, writes to the run directory DIR when the judge reports "Goal change: raised", meaning that a proved goal has been raised to a more significant statement. The skill copies the file or files holding the earlier goal's proof into it and overwrites any previous version. It exists for a user who stops the run at that point. No later step reads it, and proof.md stays the deliverable. On a problem that fixes its claim there is nothing to raise to, so the file never appears.